When a contractor's engagement ended, Ingrid removed him from the console and ticked the offboarding box. Her company uses Claude Desktop and Claude Code on a cloud provider, and she also counts on trimmed model menus to keep people away from certain models.

Both habits leave a gap. Sessions on a cloud provider authenticate against the provider, and the provider's access policies govern them, so removing a user from the console doesn't end their access to the provider. Likewise, the model lists in Claude Desktop on 3P (Claude Desktop on a third-party cloud provider) and in Claude Code only set what users can pick in those apps. Hard limits must be set at the provider. Ingrid should end the contractor's access there and enforce model restrictions in provider policies, for example by denying `bedrock:InvokeModel` on AWS to block a model from the start.